# Code review: an agent upgraded from Claude Haiku 3.5 to Claude Haiku 5.5

The pull request changes the model ID of a Messages API coding agent to `claude-haiku-5-5` and adds this setting:

```json
{
  "thinking": { "type": "enabled", "budget_tokens": 8000 }
}
```

**Thinking setting.** Claude Haiku 5.5 returns a 400 error for this value. Change it to `{"type": "adaptive"}`. The parser also takes the first content block as the answer, and it should select blocks by `type`.

**Token budgets.** The `max_tokens` limit and cost estimate are unchanged from the old model. Please recount the prompts, because identical text comes to more tokens on Claude Haiku 5.5 and large images come to more visual tokens. Dropping `thinking` from the request would still leave adaptive thinking running.

**Tool versions.** The agent declares `code_execution_20250522`, which should become `code_execution_20250825` or later. Its text editor tool should move to `text_editor_20250728`. Both upgrades apply to code coming from Claude Haiku 3.5 or Claude Haiku 3, on top of every change that Claude Haiku 4.5 code needs.

**Tool arguments and stop reasons.** The dispatcher matches tool call string parameters exactly, so it must allow for trailing newlines. The loop also lacks cases for the `model_context_window_exceeded` and `refusal` stop reasons. A review of the prompts is still outstanding.

**History handling.** The agent sends thinking blocks back but rebuilds `tools` on each turn. Keep the conversation append-only, leaving `system`, `tools`, and earlier `messages` unchanged between requests. The test harness replays saved conversations through a different account, and each one has to go through the account that produced it.